Priya has just inherited her company's Claude Desktop configuration from an administrator who left. Sales staff reach Salesforce records through Claude, but nobody wrote down whether that connection was built on an early trial release or on the current one.

One field answers the question: the URL of the managed MCP server entry, which is the admin-defined setting that connects Claude Desktop to Salesforce's hosted MCP server. Priya can find it in the Enterprise Admin Console at claude.ai under **Organization settings**, on the **Connectors** page under **Desktop 3P**, or in the `managedMcpServers` key if the company uses MDM or a bootstrap server.

A URL ending in `headless-360` means the organization set up Salesforce's beta, which Salesforce retires on March 8, 2027. The current server's URL for a production org is `https://api.salesforce.com/platform/mcp/v1/platform/headless`.